**Applied twice, still broken**

Data stopped reaching a library-events chatbot's Cloud Storage bucket after a teammate tidied the Google Cloud project. The developer has run the apply again twice with no effect.

The bucket is customer-owned storage for Enterprise Frontier Safeguards (EFS, in beta), where a workspace's Sealed Safety Data is kept. Two of its failures have their own `gcloud` fixes:

* **A deleted custom role.** An apply doesn't restore it. Run `gcloud iam roles undelete` within 7 days.
* **A disabled key version.** Run `gcloud kms keys versions enable`. If the version is scheduled for destruction, run `restore` first.

The teammate had deleted a custom role the previous day, so the undelete still works. The developer runs it immediately, since data from failed writes can be lost after about 46 hours.